A sales enablement director has one colleague with brilliant homemade tools that run only on that person's setup. She needs a way to get them into everyone's hands quickly.

At Anthropic, Jared Sires solves this by building with Claude Code and shipping with Claude Cowork. According to Anthropic's June 5, 2026 article, he packages skills and MCP connectors into a Sales plugin that anyone can install in minutes. Within months of its launch, roughly 80 percent of Anthropic's sales org was using it. The remaining 20 percent were largely new hires. Sires considered them the next challenge to tackle, because the skills had been built specifically to help people ramp faster.